**Who has to upload brand assets for Claude Design**

Most team members never need to upload brand assets to get on-brand results from Claude Design. That work is done when a designer sets up the organization's design system, which every project in the organization then uses with no extra step. A company that runs several brands, or whose sub-teams have different needs, can keep more than one design system in the same organization.